**`too_many_connector_requests` (HTTP 400)**

`too_many_connector_requests` is an HTTP 400 error code that the Admin API's Approve Connector Request endpoint (`POST /v1/organizations/connector_requests/{directory_connector_id}/approve`) returns when there are more connector requests than the endpoint can read in one call. Retrying will not help. The error message says which filter, if any, narrows the call. The endpoint, which enables a directory connector and approves the members waiting on it, is part of the beta Connectors API. That API is limited to Claude Enterprise organizations and is unavailable to Claude Console organizations and organizations with HIPAA readiness enabled.